**Q: I've been assuming that in claude-for-manufacturing a skipped document integrity check stops `quote-build` just like a failed one. Right?**

No, the two results are handled differently. The plugin's geometry estimate contract records the check's outcome in `document_integrity.result`, inside the estimate's `model` block, and `quote-build` reads it before deriving hours.

A result of `foreign_geometry` blocks. It means the design step failed, and no hours are derived from that model.

A result of `not_checked` only degrades. Hours may still be derived after Gate 3, the point where the estimator rules on the geometry estimate, and the internal sheet says that the integrity check did not run.